**Exercise: make a research agent responsive during slow calls**

*Problem.* A Python service uses Claude Managed Agents. Its agent calls a crawler that runs for minutes, and users get no answers in that time. The agent lists two predefined agents for subagents. (a) Name the feature that helps. (b) State what must be in place. (c) Write the session request. (d) Describe a check that it works.

*Solution.*

(a) Async tools. The agent issues its calls from short scripts that it writes, which frees it to keep working and respond to messages while the calls run. Managed Agents is in beta, with the header `managed-agents-2026-04-01`.

(b) The configured agent's model must support async tools, and so must the model on each of the two predefined agents; the same rule applies to agents listed for workflows. The service also needs an agent environment and the latest version of the SDK (or of the CLI).

(c)

```python
session = client.beta.sessions.create(
    agent=agent.id,
    environment_id=environment.id,
    async_tools={"type": "enabled"},
)
print(session.id, session.async_tools.type)  # sesn_01... enabled
```

Reading `session.async_tools.type` returns `enabled`. No session budget is set here, and one can't be added after creation.

(d) Trigger the crawler, and while its call is open, send a `user.message` such as "List the questions we still need to answer." The agent can produce an `agent.message` before the crawler's result arrives. An answer that follows the result is valid as well, so a solution that requires the reply to come first is incorrect.